**Q: We're on an Enterprise plan, so I assumed Claude Cowork was already emitting OpenTelemetry events and we just needed to go find them. Where do they end up?**

They don't end up anywhere yet, because nothing is exported by default. Claude Cowork sends OpenTelemetry events only when an admin configures an OTLP endpoint, meaning the URL of your OpenTelemetry collector. A Team or Enterprise plan makes the feature available, but the plan alone doesn't start any export.

To turn it on, an admin opens **Organization settings > Cowork**, enters the OTLP endpoint, selects the protocol, adds any authentication headers, and saves. Events start reaching the collector immediately after that.